**Q: Is Claude in Chrome just a chat panel beside the page, or can it really do things?**

It does take actions. Claude in Chrome is a browser extension that adds Claude as a sidebar in Google Chrome, where it can observe what you are working on and act directly in the browser. That makes it best for web research, email management and browser automation. Typical uses include summarizing articles, research papers and web pages as you browse, drafting email responses, automating repetitive forms, and testing website features or moving through multi-step workflows without clicking each step yourself.